The team behind a language-tutoring app needs to send an extra JSON field in a Claude request, and the typed Go struct has no place for it. A developer is about to drop the library for that call and assemble the body by hand.

The Anthropic Go SDK handles this with the request option `option.WithJSONSet`, which inserts an undocumented field into the request body. Its first argument is the field's location, written in sjson path syntax, where dots lead into nested objects. The second argument is the value to place there.

```go
message, err := client.Messages.New(context.TODO(), params,
	option.WithJSONSet("some.json.path", map[string]string{"my": "object"}),
)
```

In this call, `params` is the usual `anthropic.MessageNewParams`, and the path and value are placeholders for the real field. The tutoring app keeps its typed call to `client.Messages.New` and gains the additional body field.